Mei's startup sells a recipe-planning assistant to catering firms, and she has just changed her requests so that each firm is charged for its own usage. The first test call is rejected with HTTP status 400.

Her request to the Claude API sets `billing_policy.bill_to` to `"user_profile"`, but it names no user profile, the record that a platform registers for one of its end customers. In that case the API returns the error code `user_profile_required` with HTTP status 400, because the request asks to bill a profile without saying which one.

The profile to bill is named in the `anthropic-user-profile-id` header:

```
anthropic-user-profile-id: {user_profile_id}
```

Mei gets that ID when she registers the catering firm with `POST /v1/user_profiles`. Each request that sets `billing_policy.bill_to` to `"user_profile"` needs the header.